A tool-rental company is splitting its reservation agent's backend into a Java service and a C# service. The hardening checklist that both teams inherited uses snake_case names such as `allowed_domains`, and neither team can find those names in its SDK.

The security fields of Claude Managed Agents (beta) are the same settings under language-specific spellings. Java and PHP use camelCase, while C# and Go use PascalCase:

| Field | Java, PHP | C#, Go |
| --- | --- | --- |
| `injection_location` | `injectionLocation` | `InjectionLocation` |
| `allowed_domains` | `allowedDomains` | `AllowedDomains` |
| `permission_policy` | `permissionPolicy` | `PermissionPolicy` |
| `default_config.enabled` | `defaultConfig.enabled` | `DefaultConfig.Enabled` |

C# and Go also capitalize the one-word fields, writing `networking` as `Networking` and `budget` as `Budget`. To restrict a web tool's sites, then, the Java team sets `allowedDomains` and the C# team sets `AllowedDomains`.